Scrolling through an AWS account after a colleague deployed the re:Invent 2025 long-horizon coding agent demo, an administrator keeps seeing the same words in resource, stack and secret names and wonders where they come from.

Two CDK context variables in the archived anthropics/riv2025-long-horizon-coding-agent-demo repository produce them. Context variables are settings that the CDK stack reads at deploy time. `projectName` defaults to `claude-code` and is the prefix for AWS resource names. `environment` defaults to `reinvent` and is the suffix for both the stack name and the secret paths. The stack itself is named `claude-code-reinvent`, which matches the two defaults.

Either value can be overridden with `cdk deploy -c key=value`, although the Developer Onboarding Guide says to always deploy through `make deploy-infra`, which supplies the right `vpcId` and `agentCoreRoleName`.